An admin who wants Claude to wait until someone calls on it by @-mention in a Slack channel can store that choice through the Claude Tag API, a beta for Claude Enterprise organizations. Unmentioned replies remain possible in two places: threads that Claude has already joined, and code channels, which are channels started from a parent channel and in which Claude also responds to a person's messages with no mention. The setting is `reply_mode`, and the value is the object `{"type": "mention_only"}`, which claude.ai shows as **Only when @-mentioned**.